Only one small edit is needed on a bakery franchise's supply-ordering agent, and Dmitri, who set it up, would rather make that edit with his own hands than hand it to a coding assistant.

Risk detection in Claude Managed Agents gives an administrator two ways to apply the fix for a flagged agent. Dmitri's way is to click **Open agent** and change the agent himself, guided by the recommendation under **What to do** in the finding. The alternative sits under **Fix with Claude Code**: a prompt that he could read with **Show full prompt** and send to Claude Code with **Open in**.

Whichever route he takes, existing sessions keep the tools that they started with. Dmitri still has to interrupt the running ones and then update the tools of each session or archive it, knowing that an archive is permanent and can lose files.